**I assumed Claude Enterprise lets each department bring its own Azure key, the way you pick a workspace in the Console. True?**

That assumption is wrong. Attaching a key to a workspace is the Claude Platform model. On Claude Enterprise, customer-managed encryption keys (CMEK) cover the entire organization, and you can add just one key.

The choice is also final. After you add an Azure Key Vault key, you can't remove it from the organization or swap in another. Should the key be deleted, Anthropic can't recover the data that it protects. Settle on the key before an Owner or Primary Owner adds it.